**What a stopped session loses**

A Claude Managed Agents session whose sandbox was locked down by the kill switch of the openshell-policy reference (anthropics/claude-quickstarts) comes back without its granted network rules and without anything in its `/workspace`. The locked sandbox is replaced, not reused, at the session's next run, and the new one starts from the profile's current starting policy. While the stop stands, the session's grants are also left out by promote, the step that proposes additions to `policy.yaml`. Lifting the stop requires matching its scope: following `stop --all`, a `resume --session` leaves that session stopped, because `agentpolicy resume` lifts only a stop of the same scope.